Field-by-field merging is how an `mcp_toolset` combines `configs` (per-tool settings) with `default_config` (set-wide settings) in the Claude Messages API's beta MCP connector for remote Model Context Protocol (MCP) servers. An entry that sets only `enabled` keeps inheriting `defer_loading`:

```json
{
  "type": "mcp_toolset",
  "mcp_server_name": "google-calendar-mcp",
  "default_config": {"defer_loading": true},
  "configs": {"search_events": {"enabled": false}}
}
```

`search_events` comes out with `enabled: false` from `configs` and `defer_loading: true` from `default_config`. The other tools get `enabled: true`, the system default, along with `defer_loading: true`.